Tomasz, a security lead at an insurance firm, is wary of generic advice about AI in software delivery. He has been assembling his own notes from conference talks and wants to know whether any guidance exists from people who have worked on this with real engineering organizations.

"The AI-native SDLC playbook" on Claude Academy is that kind of guidance. It walks through several best practices from Anthropic's Applied AI team for integrating Claude across each stage of the software development lifecycle (SDLC). The practices aim to accelerate development and make processes run faster, and they were inspired by working with customers. Tomasz can take the 14-lesson course or read the full playbook as a single page on the Claude blog. It is meant for organizations that already use Claude Code.